**The `memver_` ID prefix**

An ID beginning with `memver_` identifies a memory version in Claude Managed Agents. Memory stores, which are in beta, hold information that agents keep across sessions, and each mutation to a memory in a store produces one such version. Versions are immutable. The version endpoints support three kinds of work: auditing who changed what and when, inspecting or restoring a prior snapshot, and using redact to scrub sensitive content out of history.